`mcp-client-2026-11-21` has to stay on every follow-up request once a conversation through the beta MCP connector contains images from Model Context Protocol (MCP) tools. To continue such a Messages API conversation, return the assistant message unchanged and send the same header again. A request that has an image inside an `mcp_tool_result` block, the block holding a tool's output, returns a 400 error under any other `mcp-client` header.